`availableModels` shapes the `/model` picker in Claude Code: models the allowlist excludes are hidden. On the Anthropic API, Claude Platform on AWS, Claude apps gateway, or an LLM gateway set through `ANTHROPIC_BASE_URL`, a listed Anthropic model ID with no built-in row appears as its own labeled row. Claude Code does this for Opus, Sonnet, and Haiku versions, such as an older version the list pins. Setting `replaceBuiltInOptions` in a `modelPicker` lineup suppresses the row. Before v2.1.199, users could select such an ID only by typing `/model <id>`.